Looking up an agent's versions on Claude Models on Google Cloud (Anthropic managed) means calling `GET /v1/agents/{agent_id}/versions`, and Google Cloud IAM checks `agents.get` for that route. Fetching the agent itself with `GET /v1/agents/{agent_id}` relies on that same permission. Enumerating agents with `GET /v1/agents` is checked separately, against `agents.list`. Any of the three predefined roles is enough for these calls, because `roles/claude.viewer`, `roles/claude.user` and `roles/claude.admin` each hold `agents.get` as well as `agents.list`.